Apollo.io, a connector in the Claude marketplace, can draft email sequences that are personalized and have multiple steps. It can also create those sequences in Apollo, the B2B sales intelligence and sales engagement platform that it connects to Claude. The listing states that the sequences are created in Apollo for the user's review.